TypeScript code that streams from the Claude API should pick its dropped-connection handler by how the stream was started. If the connection breaks after streaming has begun, the error to catch is one of two things:

| How the stream was started | What to catch |
| --- | --- |
| `stream: true` | The runtime's own error, such as `TypeError` |
| `client.messages.stream()` | `AnthropicError` |

Switching from one streaming style to the other therefore changes the handler, and only `client.messages.stream()` yields `AnthropicError` for this failure.